**Q: What does the tinyshop web page have to do about impatient double clicks, rejected actions and odd amounts typed into a field?**

The web page rules in the `RULES.md` of tinyshop, the sample shop in Anthropic's claude-cookbooks repository, cover each case. One click does one thing, and a second click while the first is still on its way does nothing. A refused action shows why and leaves the page as it was, meaning the same person, order and page of orders. An amount that a person types is read to the cent, or else it is refused before anything is sent. The last rule, number 35, concerns accessibility: every control has a label that a screen reader reads out.